Handling only a single pause leaves some Claude API turns unfinished, since a continued turn that uses server tools such as web search may itself be paused. A loop fits better than a lone `if`: read the stop reason of each response, send another continuation if the turn paused, and exit when a different value arrives. The loop should have a cap on continuations, as a retry loop would. The value it watches for is `pause_turn`.